Feature flags are evaluated in both configurations of the Claude for M365 Office add-in. With Microsoft Entra ID sign-in and a third-party inference platform (3P), evaluation happens without sign-in at `claude.ai/api/`. With Claude accounts and the Anthropic API (1P), it happens at `claude.ai`, which is also where Anthropic OAuth sign-in takes place. On 1P, Claude inference, file uploads, code-execution containers, diagnostic traces, and the list of MCP connectors for each user travel through a separate domain, `api.anthropic.com`.